**Briefing: what the Research Desk solutions folder offers for staffing and grading analysts**

*Subject.* The Research Desk is a workshop on Claude Managed Agents, published in Anthropic's anthropics/cwc-workshops repository on GitHub. A user chats with a head-of-research agent, which dispatches one filing analyst per ticker. Each analyst delegates to sub-agent specialists and is graded by an outcome rubric. Participants write key parts of this themselves, starting from numbered `TODO(workshop-N)` stubs.

*The folder.* Completed versions of the stubbed files are kept in `research-desk/solutions`. The folder mirrors the app's layout, storing every finished file at the path it has in the app.

*Staffing the desk.* The analyst coordinator and the `dispatch_analysts` tool are both in `src/lib/provision.ts`, which accounts for TODOs 3 and 4. A custom tool is the means by which the head of research dispatches analysts, and the app's own server fulfils it, so the fan-out keeps running with the participant's laptop lid closed.

*Kicking off the outcome.* The `user.define_outcome` kickoff is TODO 6. Its finished form is in `src/lib/sessions.ts`.

*How participants use the files.* Someone who cannot finish a stub has two options: read the matching solution file side by side with their own for comparison, or copy it over the file in the app.

*Caveat.* The server does not run anything in the solutions folder. Those copies are left out of the app's build and serve as reference material, which means that a finished `src/lib/provision.ts` or `src/lib/sessions.ts` takes effect only once its code is in the app's own file.